Reading files, running commands, executing code and even browsing the web are the four abilities Anthropic lists when explaining what kind of AI a founder now directs. The specialized AI assistants that can do these things are what Anthropic's guide, "The founder's playbook: Building an AI-native startup," calls agents. In its account, orchestrating them is a central part of the founder's role at an AI-native startup.